`Anthropic.Bedrock` is the package of the Anthropic C# SDK for Amazon Bedrock. For the `bedrock-runtime` endpoint, it is added at version 0.14.1:

```bash
dotnet add package Anthropic.Bedrock --version 0.14.1
```

Two conditions come with it. A project that also references the `Anthropic` package keeps that package below version 13. The `AWS_REGION` environment variable must be set as well, because version 0.14.1 can't use the region from the AWS configuration file.